**Session refusals, repository errors and tunnel relay tokens in Python**

A Managed Agents session idle event could report a refusal as its stop reason from 2026-09-30, when the Anthropic Python SDK added that reason and the `stop_details` field. Session errors received types for repository problems on the same date. For Model Context Protocol (MCP) tunnels, a beta, the response to creating a tunnel started to include a one-time relay `token`, and Tunnel got a read-only object named `transport`. The release was version 1.10.0.